**Worked example: an NDA that lands in YELLOW**

Suppose a business development team passes a mutual non-disclosure agreement (NDA) to Claude through `/triage-nda`, the NDA pre-screening skill in the legal plugin of Anthropic's knowledge-work-plugins repository. The screen finds no RED trigger, but three points stand out.

1. **Term.** The agreement runs 5 years with 7 years of survival. The skill gives those figures as its example of a term longer than standard but within market range, which is a YELLOW trigger.
2. **Return and destruction.** The skill checks four things in this clause. The draft is triggered on termination or upon request, covers all copies, and asks for a certification of destruction, which is reasonable, where a sworn affidavit would be onerous. The fourth item is absent: an exception for retaining copies required by law, regulation or internal compliance/backup policies. The skill regards that exception as likely implied but says it should be added, so this point is YELLOW too.
3. **Breach notice.** An obligation to notify of a potential breach is unusual but not harmful, and it is another YELLOW item.

Any one of these would have sufficed, since YELLOW applies when one or more such issues appear in an NDA that is not fundamentally problematic. Other findings leading to the same class are a definition broader than preferred but not unreasonable, one missing standard carveout that is easy to add, a residuals clause narrowly scoped to unaided memory, an acceptable but non-preferred governing law jurisdiction, workable marking requirements, and minor asymmetry in a mutual NDA, such as one party having slightly broader permitted disclosures.

The skill directs Claude to flag the three specific issues for counsel review. Counsel can likely resolve them with minor redlines in a single review pass.